**Letter to a new teammate: how we hunt for prefix changes**

Welcome. Our assistant runs on the Claude API with preserved thinking, and you'll sometimes be asked whether our code breaks the prefix check. A thinking block fails that check when something before it changed after Claude produced it. How you investigate depends on the evidence in hand.

Sometimes there is only a suspicion, and no Claude Code. In that case, capture the request bodies of one conversation, and pick one that includes a compaction or a tool change, since plain turns don't reach that code. Compare each body with the one before it, leaving out the turns it added.

More often you'll have an entry from `input_transformations`, the array that responses from thinking models carry when we send the beta header `thinking-binding-controls-2026-08-01`:

```json
{"type": "thinking_dropped", "path": "messages.1.content.0", "reason": "prefix_binding_mismatch"}
```

Trust that `path` as an index into what was sent, because it always gives the block's place in the request. The position in the 400 error "The block is bound to a different conversation" can differ from our array's index. Take the first entry's `path`, then compare `system`, `tools`, and `messages` up to it against the conversation at the time the block was produced. If the array lists every block, look at `system` and `tools` before anything else. When logs are missing, resend with `prefix_mismatch_behavior` set to `"error"` and read the sentence about what differs, if the message has one.

One more habit: where a proxy or library that we don't own sits between us and the API, our own logs show only our side. Put what it sends next to what we sent.